Lacuna Research does more than locate machine learning and AI papers: it lets Claude read them. According to the connector's listing on the Claude marketplace, Claude can read four things for a paper, namely its summary, its figures, its full text and the papers related to it. The content comes from Lacuna, a knowledge graph of ML and AI research.